Dana maintains a payments library and keeps hitting a concurrency bug that needs careful thought. Working in Claude Code with Claude Opus 4.7, she wants a step above the `high` effort level without going all the way to `max`.

Claude Code 2.1.111, released April 16, 2026, added that middle step. Effort is the setting that trades speed against intelligence, and the release introduced a new level, `xhigh`, for Opus 4.7, placed between `high` and `max`. Dana could pick it in three places: the `/effort` command, the `--effort` flag, or the model picker.

The level was tied to one model. In that release, any model other than Opus 4.7 fell back to `high`, so Dana needed to be on Opus 4.7 for `xhigh` to take effect.